Kenji, a product manager, asks Claude things in Slack all day. Some requests go in the project channel and some in a private message, and he can't tell which of them count against his own account and which the company pays for.

With Claude Tag, the Slack integration in beta on the Team and Enterprise plans, the place where he asks determines who is billed. Tagging @Claude in a channel is billed to the organization, and in that setting Claude acts under the organization's identity. A direct message with @Claude is billed to Kenji's own Claude account instead. So a task he hands over in the project channel lands on the organization's Claude Tag spend, while the same question sent privately is charged to his account.